**`rl.question()`, EOF and `SIGINT` in the TypeScript MCP client**

`rl.question()` in Node's `readline` does not reject by itself when stdin reaches end of file (EOF). The TypeScript client in the "Build an MCP client" tutorial (Model Context Protocol docs, 2026-07-28) works around this by aborting an `AbortController` on the `close` event and handing its signal to the prompt, so Ctrl-D unblocks it. Readline also takes Ctrl-C itself in a terminal, so a `SIGINT` handler exits at once with code 130.

```typescript
const ac = new AbortController();
const onClose = () => ac.abort();
rl.on("close", onClose);
rl.on("SIGINT", () => process.exit(130));

message = (await rl.question("\nQuery: ", { signal: ac.signal })).trim();
```